**Q: I'm new to message batches. In the beta part of the Anthropic TypeScript SDK, how do I start one, look it up later and call it off if I change my mind?**

Use three methods on `client.beta.messages.batches`, the beta namespace for message batches:

```ts
client.beta.messages.batches.create({ ...params })
client.beta.messages.batches.retrieve(messageBatchID, { ...params })
client.beta.messages.batches.cancel(messageBatchID, { ...params })
```

Starting a batch is `create`, which sends POST /v1/messages/batches. Looking one up is `retrieve`, which sends GET /v1/messages/batches/{message_batch_id}. Calling it off is `cancel`, which sends POST /v1/messages/batches/{message_batch_id}/cancel. The last two take the batch's ID, `messageBatchID`, as their first argument, followed by a params object. All three return the same type, a `BetaMessageBatch`, so one type annotation covers creating, retrieving and canceling.